**Reaching a cloud gateway on internally used public IPv4 space**

Some organizations use public IPv4 address space for their internal networks and run a cloud gateway there. To let the `/login` command in Claude Code reach such a gateway, the organization adds a key to the managed settings it deploys, which is the only permitted location. That key is `gatewayInternalNetworks`.